Expiry, set on a Claude Files API upload with `expires_in_seconds`, has one clear effect on requests: after the file expires, a Messages API message that references its `file_id` fails. That effect should not be read as proof of removal, because expiry is not a guaranteed-deletion control. Read "File expiration" in Claude Platform's Files documentation before depending on it for data handling.